For an internal dashboard at a furniture retailer, a developer is writing a test fixture that mimics Anthropic's reply after a Google Cloud Storage bucket is registered. She needs the exact fields, and wants to know whether a null value signals trouble.

The Admin API for customer-owned storage in Enterprise Frontier Safeguards (beta) returns an External Storage, Anthropic's record of the bucket:

```json
{
  "type": "external_storage",
  "id": "estrg_01SDCCSbTxrXDpWc1phhtcfK",
  "display_name": "Claude retention",
  "user_profile_id": null,
  "provider_config": {
    "type": "gcp",
    "project_number": "123456789012",
    "bucket_name": "acme-claude-retention",
    "region": "us-east5"
  },
  "status": {"type": "pending_configuration"},
  "setup_template_version": null,
  "created_at": "2026-10-08T17:00:00Z",
  "updated_at": "2026-10-08T17:00:00Z"
}
```

A newly registered record has `status.type` set to `pending_configuration` and `setup_template_version` set to null, so the fixture should treat both as the normal starting state. The dashboard should store `id`, since later setup steps, such as activating the bucket, use it.